`BetaStorageVerificationFailedErrorDetails` is an error details object in the Claude API's beta External Storage endpoints, which manage buckets registered from an organization's own cloud account. Its `error_code` is `"storage_verification_failed"`. The `failed_checks` array holds one `BetaExternalStorageFailedCheck` for each check that failed. The `field` string is optional and nullable, names the request field at fault, and is sent when the refused request is a Workspace's create or update.

```
error_code: "storage_verification_failed"
failed_checks: array of BetaExternalStorageFailedCheck
field: optional string or null
```